**First step after `stop_reason: "schema_enforcement_failed"`**

`stop_reason: "schema_enforcement_failed"`, which Claude models later than Claude 5.5 can return when structured output doesn't match the supplied schema, calls first for discarding the response. Discarding has two parts. Don't run any tool calls that the Claude API response contains, and don't add the response to your conversation history. The other recovery steps, such as sending the request again, come after this one.